Claude's OpenAI SDK compatibility layer takes its rate limits from Anthropic's standard limits for the `/v1/messages` endpoint. The layer lets code written with an official OpenAI SDK reach Claude models through Chat Completions (`POST /v1/chat/completions`), mainly to test and compare model capabilities. Although the request path is the OpenAI-style one, the limits that apply are those Anthropic defines for `/v1/messages`. Code that tracks usage can read `x-ratelimit-remaining-requests` and `x-ratelimit-remaining-tokens`, both fully supported response headers.